Marta manages laptops for a Claude Enterprise organization whose staff use only Cowork in Claude Desktop and never the terminal. She wants to decide how long old tasks stay on each machine, and she has searched the Claude Desktop policy keys without finding a control.

The control is `cleanupPeriodDays`. With the HIPAA configuration applied (an Enterprise organization setting for organizations that have a Business Associate Agreement with Anthropic), Claude Desktop deletes inactive Cowork tasks after that many days. She couldn't find it because it is a Claude Code managed setting, not a Claude Desktop policy key. She delivers it through Claude Code's managed settings even though nobody uses Claude Code in the terminal.

Claude Desktop reads this key itself, and the Cowork task doesn't. It also keeps applying when the Claude Desktop policy sets `requireCoworkFullVmSandbox` to `true`.